`axt-verify` is Anthropic's open-source verifier for the Access Transparency transparency log. That log, in beta and read through the Compliance API, is an append-only, cryptographically signed record of an organization's Access Transparency events. The tool verifies the log's signed checkpoints and Merkle proofs, which lets an organization check that no event was removed or altered after being committed. Its repository is at https://github.com/anthropics/axt-verify.